The `/review-contract` skill in Anthropic's legal plugin identifies five common data protection problems in contracts. They are the absence of a Data Processing Agreement/Addendum (DPA) when personal data is being processed, blanket authorization for sub-processors without notification, a breach notification timeline longer than regulatory requirements, no cross-border transfer protections when data moves internationally, and inadequate data deletion provisions.